# Review of a Draft Tip Sheet on Claude Cowork

A colleague drafted four tips on using Claude Cowork away from a desk. Each one needs a correction.

**Draft: "Projects made from a folder sync to your account, files included."**
Half right. A project created from a folder on your computer does move to your Claude account automatically, but the files themselves aren't uploaded. Add the exception for the legacy interface, where the message box shows separate **Chat** and **Cowork** options: on Team and Enterprise plans there, a project tied to a local folder supports Cowork sessions on desktop only.

**Draft: "From your phone, Claude can reach your computer at any time."**
This omits the condition. Local file access, browser use, and computer use (Claude clicking, typing, and navigating your screen) work from web and mobile through Claude Desktop, which has to be open on the computer.

**Draft: "All browsing stops when the desktop app closes."**
Too broad. The built-in browser needs the app open. Claude in Chrome is the exception and can work with Claude Desktop closed.

**Draft: "Use an incognito chat for quick scripts and throwaway files."**
Remove this tip. In the unified Claude experience, where chat and Cowork are combined, incognito chats don't let Claude run code or create files.

**Suggested replacement text:** "Keep Claude Desktop open when a task needs local files, the built-in browser, or computer use. Folder-based projects move to your account without their files. Run code and create files outside incognito chats."